To join a session, a Unity app built on the Zoom Video SDK needs `sessionName`, `userName` and the role type settled in advance, along with a session JWT token that the backend has generated. The SDK Key and Secret that serve as the app's credentials stay on the server side. These three requirements are set out in the credentials check of the Video SDK Unity 5-Minute Preflight Runbook, part of the partner-built Zoom plugin for Claude.